# How to Find the CRM Calls in Zoom Revenue Accelerator

This guide matches common CRM jobs to endpoints of the Zoom Revenue Accelerator API, as inventoried by the partner-built Zoom plugin in anthropics/knowledge-work-plugins. Before writing code, look up each operation's exact scopes on its Zoom API Hub page, since scope names are set per operation.

**Register the connection.** Send a POST to the settings path. The operation ID is `registerCrm`.

```
POST https://api.zoom.us/v2/zra/crm/settings
```

**Check what is registered.** A GET on the same path, `getCrmRegistration`, returns the current CRM API registration.

```
GET https://api.zoom.us/v2/zra/crm/settings
```

**Bulk import records.** Accounts, contacts, deals and leads each have a separate path, and POST is the bulk import method on all four.

```
POST https://api.zoom.us/v2/zra/crm/accounts
POST https://api.zoom.us/v2/zra/crm/contacts
POST https://api.zoom.us/v2/zra/crm/deals
POST https://api.zoom.us/v2/zra/crm/leads
```

**Read records back.** Keep the path and switch the method to GET. For leads, for instance:

```
GET https://api.zoom.us/v2/zra/crm/leads
```

**Poll an async task.** When you hold a task ID, place it in the `{taskId}` slot. This operation, `getAsyncTask`, polls for the task's result.

```
GET https://api.zoom.us/v2/zra/crm/tasks/{taskId}
```

**Remove the connection.** DELETE on the settings path unregisters the CRM API connection under the operation ID `unregisterCrm`.

```
DELETE https://api.zoom.us/v2/zra/crm/settings
```

The settings path therefore accepts three methods (POST, GET and DELETE), each object path accepts two (GET and POST), and the task path accepts GET alone. The plugin intends its inventory for endpoint discovery and keeps orchestration patterns in its `../examples/` folder, which it says is not the canonical place for path names.